**Three families of value creation levers compared**

Step 2 of the `value-creation-plan` skill in Anthropic's anthropics/financial-services repository sorts the levers available to a private equity portfolio company into three families of five. All of them are mapped to an EBITDA bridge, the walk from current to target EBITDA, over the hold period.

| Revenue growth | Margin expansion | Strategic / multiple expansion |
|---|---|---|
| Organic growth: price increases, volume growth, market expansion | Pricing optimization: price increases, mix shift, bundling | Platform building: add-on acquisitions, tuck-ins |
| Cross-sell / upsell: new products to existing customers | COGS (cost of goods sold) reduction: procurement savings, supplier consolidation, automation | Recurring revenue shift: from project to recurring or subscription revenue |
| New market entry: geographic expansion, new verticals, new channels | OpEx (operating expense) optimization: overhead reduction, shared services, offshoring | Market positioning: category leadership, brand building |
| Sales force effectiveness: hire reps, improve conversion, shorten the cycle | Technology investment: automation, systems integration, data analytics | Management upgrades: key hires to professionalize the business |
| M&A / add-ons: bolt-on acquisitions to add revenue and capabilities | Scale leverage: fixed cost leverage as revenue grows | ESG / governance: board formation, reporting improvements |

Some actions appear in more than one place. Price increases are listed under organic growth in the revenue family and under pricing optimization in the margin family. Automation sits under both COGS reduction and technology investment. Acquisitions show up as a revenue lever and again as platform building in the strategic family.

Acquisitions also receive a specific note. According to the skill, add-on M&A is often the largest value creation lever, so the pipeline should start on Day 1.